Siobhán writes internal tooling for a furniture retailer. Her script edits the rules that let outside systems obtain Anthropic tokens, and its log line for failures prints only the HTTP status. A bare "403" tells her on-call colleagues very little.

The script calls the Claude API's Update Federation Rule endpoint, `POST /v1/organizations/federation_rules/{federation_rule_id}`, which partially updates a federation rule, a binding between an external OIDC identity and Anthropic. Like any method, it can return the general HTTP errors. It also has a specific error code, `sandbox_egress_restricted`, which comes with HTTP status 403. The code appears in the response body as the value of `error.details.error_code`.

Siobhán changes her handler to read `error.details.error_code` from the body and log it beside the status, so that a 403 carrying `sandbox_egress_restricted` shows up under that name.